**Passing a timestamp with an offset to `starting_at`**

*I'm in Tokyo. To get my local business day from the Claude Code Analytics API, should I send `2025-09-08T00:00:00+09:00`?*

Send a plain date instead. The `starting_at` parameter is written as YYYY-MM-DD and represents midnight UTC on that day. All dates in the Claude Code Analytics API are UTC, and each request returns metrics for that single day:

```
https://api.anthropic.com/v1/organizations/usage_report/claude_code?starting_at=2025-09-08
```

Records in the response carry the matching UTC timestamp, `"date": "2025-09-08T00:00:00Z"`. Midnight UTC is 09:00 in Tokyo, so work done at 08:00 local time on September 8 lands in the September 7 report. Because the metrics are daily aggregates, label your charts as UTC days rather than local ones.